Finding out which Agent Skills exist does not take separate endpoints for Anthropic's pre-built ones and your workspace's uploaded custom ones, because one listing covers the two together. When only one kind is wanted, the results can be narrowed by origin. On the Claude Platform, the listing comes from the Skills API's List Skills endpoint, and the narrowing is done with its `source` parameter.